**`BookList.books`: a generic field that yields a schema**

`BookList.books`, a field of type `List<Book>`, is something the Claude Java SDK can derive a structured outputs JSON schema from. Java retains generic type information for fields in the class's metadata, so the element type `Book` is still known.

```java
static class BookList {
    public List<Book> books;
}
```

Here `Book` is another class that you define. Outside of fields, generic type erasure applies, and a local variable of type `List<Book>` cannot produce a valid JSON schema.